Suppose an existing Claude Managed Agent needs a different system prompt. PHP code supplies three things: which agent, its version, and the replacement value. Since a changing edit yields a new version, the response reports that version for later use. The PHP SDK handles this through `agents->update()` on the beta client.

```php
$updated = $client->beta->agents->update(
    $agent->id,
    version: $agent->version,
    system: 'You are a helpful coding agent. Always write tests.',
);
$newVersion = $updated->version;
```